A developer on a hotel booking platform is porting a bucket-setup tool from PHP to Rust. The PHP version searched a failed call's error text for the reason Anthropic refused it. The same search in Rust finds nothing.

The tool uses the Admin API for customer-owned storage, which in the Enterprise Frontier Safeguards beta keeps a workspace's Sealed Safety Data in the customer's own bucket. When the API turns down one of these requests, the SDK call fails with an error. In Python, TypeScript, C#, Go, Java, PHP and Ruby, the text of that error contains the complete response body, and `error.details.error_code` can be read from it.

Rust differs, since the body isn't included in its error text. The ported tool should call `error_code()` on the API error to get the code, for example `organization_not_eligible`.